**My understanding is that the differentiation skill in Claude for Teachers gives struggling students different core content from advanced students. Is that how it works?**

No, the core content stays consistent across tiers. The `k12-lesson-differentiation` skill, from the anthropics/k12-teacher-skills repository, takes an existing lesson and adapts it into tiered versions for students who are below, at and above proficiency level. It also adapts the lesson for specific student needs. All three tiers keep the lesson's core content in common, so the below-level and above-level versions are adaptations of one lesson. Note that the skill starts from a lesson that already exists; building a new plan is the job of `k12-lesson-plan-creation`.